**Q: I'd like to extend the road trip planner with another resource, maybe a memory store. What do I have to touch?**

Adding a Managed Agents resource to the road trip planner quickstart in `anthropics/claude-quickstarts` takes three changes:

1. Add one more file in `agents/`, `environments/`, `vaults/` or `memory_stores/`, and add that directory to the `ant apply` line in `agents/setup.sh`.
2. Add one more getter in `src/lib/resources.ts`, the module that reads resource IDs from `claude-lock.json`.
3. Add one more `archive` line in `agents/teardown.sh`.

The apply line as shipped is `ant apply --yes agents environments vaults`, so a memory store requires extending it:

```bash
ant apply --yes agents environments vaults memory_stores
```